**Cloud environments in Claude Code**

A cloud environment is the saved configuration that every Claude Code cloud session runs in. It is where three things are configured: network access, environment variables, and setup scripts. If you don't have one yet, onboarding can set up a **Default** environment with **Limited** network access. In the Desktop app, you start a cloud session by selecting an environment under **Cloud** in the environment selector.